Mei runs network operations for an engineering department. She is documenting a new internal service, the Claude apps gateway, and needs to record which encryption protocol versions its front door refuses.

The front door here is the internal Application Load Balancer (ALB) created by the gateway's AWS Terraform module, kept in `examples/gateway/aws/terraform` of the anthropics/claude-code repository. Its listener pins a single TLS policy:

```
ELBSecurityPolicy-TLS13-1-2-2021-06
```

That policy excludes TLS 1.0 and TLS 1.1, so Mei can list both as not accepted. The pin is one of the module's guard rails, which apply TLS everywhere it terminates. The same HTTPS listener serves the ACM certificate for her internal gateway hostname, which she supplies through the `acm_certificate_arn` variable in `terraform.tfvars`.